Questions about which products Bajaj Finance offers, what it charges and who is eligible can be answered in a conversation with Claude. So can questions about a customer's own EMI Network Card (EMI being an equated monthly instalment): its limit, its status and its card details. Both the card view and the product answers are features of the Bajaj Finance connector, a Claude marketplace listing that links Claude to the customer's account.